Say a Claude model tier at low effort lands just short of the required eval score, by a gap smaller than the variation seen between baseline repeats. That result may be noise, and raising effort because of it would move a cost search into a more expensive cell. The cell is therefore run again first. In the model × effort cost walk, this is the rule that fails inside the noise bar of the quality floor get re-tested before any rightward step.